The single-install removal procedure for Claude Enterprise MCP tunnels takes one cluster or host out of service while the tunnel runs on others. An install here is one cluster's or host's own deployment of the tunnel stack. The tunnel and its connectors are left in place. The procedure has one exception: when the install is the last one, you remove the tunnel itself instead.